# Threads and their streams in a multiagent session

A multiagent session in Claude Managed Agents (beta, header `managed-agents-2026-04-01`) consists of session threads: one primary thread, plus child threads on which subagents work. The field `parent_thread_id` tells them apart. It is null on the primary thread and holds a value on every child. A Python client separates the children like this:

```python
children = [
    thread
    for thread in client.beta.sessions.threads.list(session.id)
    if thread.parent_thread_id is not None
]
```

## Two endpoints

Events can be read at the session level or from a single thread, since each thread has an event stream of its own:

- `GET /v1/sessions/{session_id}/events/stream`
- `GET /v1/sessions/{session_id}/threads/{thread_id}/stream`

The paths are not parallel. The `/events/stream` suffix belongs to the session level alone, and the thread path finishes with plain `/stream` after the thread ID. A URL ending in `/threads/{thread_id}/events/stream` names an endpoint that does not exist, and a wrong path produces a 404.

## Previews on each endpoint

Event deltas let a client show response text while the model is still producing it. Both endpoints turn them on through the `event_deltas[]` query parameter, repeated once per event type. A thread stream accepts the same two values as the session-level stream, `agent.message` and `agent.thinking`, and any other value returns a 400 error.

The scope of a preview is the thread that the connection reads. On the session-level stream, that is the primary thread. Previews from a child thread are never copied onto it, so a client that wants a subagent's text as it is generated connects to that subagent's thread stream and opts in there. Opting in on one connection has no effect on another. Previews are best effort on both endpoints, and the buffered `agent.message` event remains the record.